People who make Lenses for Snapchat and Spectacles can get help with that augmented reality (AR) work from a plugin in the Claude marketplace. According to its listing, the plugin is an agentic AI system that covers three activities: building Lenses, debugging them, and generating them, all by way of natural language. The plugin is called Lens Studio, and its listing also refers to it as the Lens Studio AI extension.